The synthesize-research skill in Anthropic's product-management plugin (anthropics/knowledge-work-plugins on GitHub) says survey analysis should examine the shape of responses, not just their average. It contrasts a bimodal distribution, with lots of 1s and 5s, and a normal distribution, with lots of 3s, and says the two tell different stories. It adds that a 3.5 average could mean everyone is lukewarm or could mean that half love it and half hate it.